Reviewing her agents' common notes file, a data journalist finds that two of them chased the same lead independently and a third took an approach that contradicts theirs. Nobody was assigning the work.

This is an expected cost of shared state, the pattern where agents read and write a common store without a central coordinator. Anthropic's "Multi-agent coordination patterns" post of April 10, 2026 warns that without explicit coordination, agents may duplicate work or pursue contradictory approaches. Outcomes are also less predictable, since system behavior is produced by agent interactions rather than by top-down design.

Part of her problem is tractable. The post says duplicate work and concurrent writes have known engineering fixes, and it names three: locking, versioning and partitioning. It treats these issues as distinct from reactive loops, in which agents keep answering each other's writes, which it calls a behavioral problem.